Lena trains new hires at a digital agency and is writing a one-page cheat sheet. She knows her team's Claude plugin for TikTok advertising covers audits, planning and reports, but she needs the exact skill names spelled correctly.

The TikTok Ads Skills by PaidSync.ai plugin contains six skills, and every name begins with `tiktok-`:

- `tiktok-account-audit` audits a TikTok Ads Manager account.
- `tiktok-campaign-build` plans a campaign from a short brief.
- `tiktok-creative-fatigue` finds ads that are wearing out.
- `tiktok-pixel-events-check` checks whether TikTok is told about sales and leads.
- `tiktok-results-recap` writes a plain results recap.
- `tiktok-wasted-spend` finds ad spend that is not paying back.

Lena copies these six identifiers onto her sheet as written, in lowercase with hyphens, next to the task that each one handles.